`browser_state` blocks, which report tabs to the Claude API's browser use tool (`browser_toolset_20260801`), must fit within these API-enforced limits:

| Item | Limit |
| --- | --- |
| Tabs in one block | 100 |
| State changes in one block | 200 |
| Length of a tab's `title` | 4,096 characters |
| Length of a tab's `url` | 4,096 characters |

Neither `title` nor `url` may contain control characters, newlines among them, or Unicode line or paragraph separators. These limits are a minimum and are not a defense against prompt injection.